Per-user delivery in Claude for M365 has exceptions: some keys cannot be set by a bootstrap response or by an Entra ID token claim. With either Entra application, Anthropic's or your own, five keys fall in this group and must be kept in the add-in manifest: `gateway_auth_source`, `entra_scope`, `graph_cloud`, `graph_client_id`, and `entra_sso`. Deployments that sign in through Anthropic's Microsoft Entra application add a sixth key to the manifest-bound list, `bootstrap_url`.